Most answers from a theater box office's client go through, but seat-upgrade results get a 400 error. Upgrades are a custom tool that a manager must approve, and the client posts the upgrade's outcome before it posts the manager's decision.

The box office agent runs on Claude Managed Agents (beta, header `managed-agents-2026-04-01`) with async tools, which let it keep working while tool calls run. Ordering in these sessions is loose: tool results and confirmations can be sent while the session is `running`, and in any order. A seat-map lookup can be answered before an earlier price check.

There is one exception. For a custom tool call that needs confirmation, the confirmation must come before the result:

```text
user.tool_confirmation     sent first
user.custom_tool_result    sent second
```

Sending the result first gets the 400 error that the team saw.